While tidying up after a finished project, a platform administrator named Daniel plans to remove an Artifact. He wonders whether its earlier versions will remain and whether he could get it back after a mistake.

The answer to both questions is no. Delete Code Artifact, an endpoint in the Code section of Anthropic's Compliance API, permanently deletes a Code Artifact and all its versions. Anthropic describes it as "a destructive operation that cannot be undone."

```
DELETE /v1/compliance/apps/code/artifacts/{artifact_id}
```

Since nothing can be restored afterward, Daniel confirms the `{artifact_id}` before sending the request. If he wants to keep a copy, he downloads it first. `GET /v1/compliance/apps/code/artifacts/{artifact_id}/content` streams the current content, and `GET /v1/compliance/apps/code/artifacts/{artifact_id}/versions/{version_id}` streams the content of one version.